A plumbing contractor wants to see a generic pitch actually repaired. The Slop Test, a reference file of the outreach-composer skill in Anthropic's small-business plugin, includes a worked rewrite with made-up people and companies. A cold email labeled 118 words, which fails every check, becomes this version, labeled 54 words:

```
Hi Dana,

Saw you filed for the Kellogg Street building. Congratulations.

Straight answer on why I'm writing: we cover six other property managers in
the area on single service plans across all their buildings. Usually works out
cheaper than per-building contracts.

Worth 10 minutes Thursday?

Thanks, Ray
```

The opener became a real fact, the credentials became a specific claim about comparable customers, and the ask became answerable. Every banned phrase is gone. The text sounds like the fictional owner, Ray, because it uses his greeting, his sign-off, his "straight answer" and his sentence length.